**The Commercial Contracts Practice Profile**

The commercial-legal plugin in Anthropic's claude-for-legal GitHub repository keeps its knowledge of a contracts team in one document. Its cold-start-interview skill questions the user and then writes a "Commercial Contracts Practice Profile" to this path:

```
~/.claude/plugins/config/claude-for-legal/commercial-legal/CLAUDE.md
```

The opening note of the profile invites direct editing. Each skill in the plugin reads the file before it does anything, so an error corrected there is corrected everywhere.

The template has eleven sections, in this order:

1. Who we are, which includes "The thing that hurts" in the user's own words
2. Who's using this
3. Available integrations
4. Playbook
5. Escalation
6. House style
7. Outputs
8. Seed documents reviewed
9. Review preferences
10. NDA triage preferences
11. Playbook monitor settings

"Who's using this" assigns the user one of three roles: lawyer / legal professional, non-lawyer with attorney access, or non-lawyer without attorney access. For a non-lawyer, the profile also holds an attorney contact, which can be a name, a team or an outside firm.

The Playbook, the team's set of contract positions, comes in two halves. On the sales side the company sells its products or services, acts as the vendor, and usually works from its own paper, meaning its own contract draft. On the purchasing side the company buys from third-party vendors or suppliers, acts as the customer, and usually works from the counterparty's paper. An "Active side" field is set to sales, purchasing or both. The template explains the split in one sentence: "The answer changes every playbook position."